**Why `thread_not_found` seconds after a good response?**

*I'm new to Claude message threads. I thought this 404 meant the thread expired, but the last reply came moments ago.*

Expiry is only one cause. In the message threads beta (`message-threads-2026-08-12`), a continue request, which sends new messages plus the previous response `id`, can also get `thread_not_found` in these cases:

- The API served the prior turn without storing it, such as a response ending in a tool call that `max_tokens` cut off.
- A fallback model produced the previous response.
- The previous response hasn't finished generating.
- The previous response includes a `compaction` block, or your new messages include one that has a summary.

Sender mismatches and content the stored conversation can't accept are further causes. The usual recovery is a new create request with the full conversation, `system` and `tools`.